Marcus maintains the build pipeline for his team's Electron app, which embeds Zoom meetings, and the sample package fails to compile on a freshly updated build machine that came with a recent Python. The Zoom plugin for Claude covers this in its Electron Meeting SDK troubleshooting notes. They report that the sample package notes mention build issues with newer Python versions, related to distutils, and suggest using older Python versions. The plugin's own advice has two parts: pin the build environment versions in CI (continuous integration, the automated system that builds the code), and document the exact toolchain used for the release branch. Marcus fixes the Python version in his CI configuration and writes down every tool version his release branch was built with.